**A missing `cost` field in the Claude Desktop on 3P status line input**

`cost` is left out of the JSON that Claude Desktop on third-party (3P) sends to a status line program when it has no value, and the program shouldn't show $0 in that case. Check for three causes:

- `inferenceModelPricingEnabled` is off.
- The session has no priced estimate yet, such as before the app records the cost of the first turn, or when the session has used only models with no price.
- Claude Desktop couldn't read its usage ledger, the local record of these estimates.